# How to test a `REVIEW.md` rule with `/eval-builder` in Claude Code

`REVIEW.md` holds rules that Claude Code's `/code-review` command follows. The `/eval-builder` command runs `/code-review` on past pull requests whose bugs are already known, so you can measure a rule before you merge it.

`/eval-builder` is in public beta. It needs a Claude subscription (API keys aren't supported), Claude Code v2.1.346 or later, telemetry left on, and a full clone of a Git repository with bug fixes or reverts in its history. Code review evals also need a session model other than Claude Opus 5, such as Claude Opus 5.5, and Git Bash on native Windows. Organizations with HIPAA enabled can't use it.

Start at the repository root:

```text
/eval-builder
```

With a test set saved, follow these steps:

1. **Hold the conditions still.** Disable Claude Code auto-updates, and stay on one model and one test set, so that the runs can be compared.
2. **Measure normal variation.** Run the eval twice with `REVIEW.md` untouched. The gap between those identical runs shows how much scores move by themselves.
3. **Write the rule.** Put it in the `REVIEW.md` at the repository root, and create that file if it's missing. You can also ask Claude to suggest a rule.
4. **Rerun the eval.** Claude reports whether the scores changed by `more than chance` and recommends keeping the rule or not.
5. **Merge.** `/code-review` follows the rule once `REVIEW.md` is merged into your default branch.

The last step reaches further than the local command. The managed Code Review service, which comments on pull requests on GitHub, reads the same `REVIEW.md`, so its reviews can change as well. Every run counts toward your usage.